**My script runs Claude Code in print mode, and stderr shows `[claude-code:unrecognized_model]`. What is it, and can I quiet it?**

That line is a diagnostic added in Claude Code 2.1.233. Print mode writes it to stderr whenever a request goes out for a model ID that Claude Code doesn't recognize. To silence it, map that ID with `modelOverrides`.

If your scripts also check skills, 2.1.233 extended a second tool. The command `claude plugin validate` began checking a bare `.claude/skills` directory, and it reports any SKILL.md files whose frontmatter fails to parse.